A personal or service account key scoped to the organization changes what `workspace_id` does in an Anthropic Terraform provider block on the Claude API. Normally the credential determines the workspace, and `workspace_id` makes the provider stop when the credential acts elsewhere. With an organization-scoped key of either kind, the argument itself picks the workspace that the provider uses, in place of the credential.